Before trying sign-up with Claude (beta) against your connector's test server, prepare two things. One is a browser with no active login to your product. The other is a Claude account whose email address meets two conditions at once: the test server holds no account for that address, and the address has been added to the test app's **Test users** list.